Which process actually edits a file for an agent on self-hosted Claude Managed Agents? It is never `cma-server`, the server that handles the API and the agent loop. File tools and shell tools execute in your sandboxes, run by separate programs that obtain their work by polling the server. You can run such a program as the `ant beta:worker` command or as an SDK worker. Either kind is called a worker.